**Porting note: moving a tool runner script between PHP and Ruby**

Anthropic's PHP and Ruby SDKs both include the tool runner, a beta helper that executes the tools Claude requests and sends the results back. The run-to-the-end methods in the two languages sound alike but return different things, which matters when translating code.

In PHP, `toolRunner` is called with named arguments, and `runUntilDone()` returns a single message, the final one. Here `$getWeather` and `$calculateSum` are `BetaRunnableTool` objects.

```php
$runner = $client->beta->messages->toolRunner(
    maxTokens: 1024,
    messages: [
        ['role' => 'user', 'content' => "What's 15 + 27?"],
    ],
    model: Model::CLAUDE_OPUS_5_6,
    tools: [$getWeather, $calculateSum],
);

$finalMessage = $runner->runUntilDone();
```

Ruby's `run_until_finished` gives back every message rather than the last alone. The tools below are instances of `Anthropic::BaseTool` subclasses.

```ruby
runner = client.beta.messages.tool_runner(
  model: Anthropic::Model::CLAUDE_OPUS_5_6,
  max_tokens: 1024,
  tools: [GetWeather.new, CalculateSum.new],
  messages: [
    {role: "user", content: "What's 15 + 27?"}
  ]
)

all_messages = runner.run_until_finished
all_messages.each { |msg| puts msg.content }
```

A line-by-line port that treats the Ruby return value as one message will therefore be wrong. The Ruby code has to go through the collection, as the `each` call does.

The stopping rules carry over unchanged. In either language the runner finishes once Claude replies without a tool use, or once an optional iteration limit is reached, and code that iterates over the runner can exit sooner with `break`.